If a recorded demonstration overlaps a skill you already have, Claude suggests changes to that skill and names it as the basis, and you choose "Update" or "Dismiss." Otherwise you see a skill labeled NEW, which you keep with "Save" or reject with "Dismiss." Both outcomes follow Claude's review of the recording in a Cowork task that it starts after you click "Done" in Claude for Mac. They appear on the proposal card, where expanding Content shows the skill for reading first. Recording requires a Pro, Max, Ultra, or Team plan.